**Mapping out issuer management before writing a wrapper**

Priyanka is a platform engineer building an internal tool for her company's Claude organization. Before she writes any code, she wants to know every action she can take on the identity issuers her organization registers.

The Claude platform's beta organization API groups these actions under federation issuers, and there are five operations: Create Federation Issuer, List Federation Issuers, Get Federation Issuer, Update Federation Issuer and Archive Federation Issuer. All five live under the path `/v1/organizations/federation_issuers`.

```
POST /v1/organizations/federation_issuers
GET  /v1/organizations/federation_issuers
GET  /v1/organizations/federation_issuers/{federation_issuer_id}
POST /v1/organizations/federation_issuers/{federation_issuer_id}
POST /v1/organizations/federation_issuers/{federation_issuer_id}/archive
```

In order, those lines are Create, List, Get, Update and Archive. Priyanka's wrapper needs five functions sharing one base path, and three of them take a `federation_issuer_id`.